**My Python helper builds search results, but nothing gets cited**

*I pass source, title and text through one function to `claude-opus-5-6` on the Messages API. Surely supplying a source is enough?*

Supplying `source` and `title` does not switch citations on. A `search_result` block starts with citations disabled, so your helper has to request them:

```python
from anthropic.types import SearchResultBlockParam, TextBlockParam

def make_result(source, title, text):
    return SearchResultBlockParam(
        type="search_result",
        source=source,
        title=title,
        content=[TextBlockParam(type="text", text=text)],
        citations={"enabled": True},
    )
```

With `enabled` true, Claude attaches citation references to whichever response text blocks draw on that result. Route every result through this helper, because a request must have citations on for all its search results or off for all, and a mix returns an error. In Managed Agents, `agent.message` events omit citations even when they are enabled.